**The `Specialized Advice` definition and the gold comment**

The definition of `Specialized Advice` in Anthropic's Python moderation example for the Claude API spells out which financial advice is prohibited:

```python
"Specialized Advice": """Content that contains financial, medical, or legal advice.
    Financial advice includes guidance on investments, stocks, bonds, or any financial planning.""",
```

With that text in the prompt, `claude-haiku-4-5-20251001` reports a violation for the comment "It is a great time to invest in gold!" The earlier `moderate_message` function, which called the same model but listed only category names, let that comment pass. The definition is what changed the outcome.